**Q: `/pdf-viewer:open` with no argument. Errors out, right?**

No, the command has a defined route for that case. In the PDF Viewer plugin from Anthropic's anthropics/knowledge-work-plugins repository, the instructions for `/pdf-viewer:open` give Claude two paths, each with its own tool:

1. When you supply a URL or a file path, Claude is told to call `display_pdf` with it, which puts the document in the live viewer.
2. When you give no path, Claude is told to call `list_pdfs` first, which shows you the documents that are available.

Running the bare command therefore starts with a list of available PDFs rather than with a document on screen.